**Shape of the List Compliance Roles response**

The List Compliance Roles response in the Claude Compliance API is a JSON object with three top-level fields. `data` is an array of role objects, `has_more` is a boolean, and `next_page` is either a string or null. The endpoint that produces it is `GET /v1/compliance/organizations/{org_uuid}/roles`. The roles themselves are inside `data`, while the other two fields deal with pagination, meaning the retrieval of results one page at a time.